Claude Haiku and Claude Opus raise opposite concerns when an Agent Skill is tested on them. For Haiku, the fast and economical model, the tester asks whether the Skill provides enough guidance. For Opus, the model with powerful reasoning, the tester asks whether the Skill avoids over-explaining. The two checks can pull apart, since instructions that work perfectly for Opus might need more detail for Haiku. A Skill intended for both should aim for wording that works well on each.